The Compliance API, which records activity, cannot be turned off by you in a Claude Console organization that has Enterprise Frontier Safeguards (EFS). This applies to the EFS beta on Claude Platform on AWS. A parent relationship does not carry the API further: when the Claude Console organization has a parent organization, the Compliance API spreads neither to that parent nor to the other organizations under it.